If nobody owns a connector's failure, nobody reacts to it until a skill further downstream reports a wrong result and a person follows the trail back. Handover is the moment to prevent this, by naming both the particular way the connector's tier (its numbered category) breaks and the person responsible for the fix. Claude is given that two-part duty by the custom-connector skill of Claude for Manufacturing, which Anthropic publishes in the claude-plugins-official repository.